`document`, `file` and `fileID` are the three names in the content block that points a Claude message at an uploaded Files API file in the Anthropic PHP SDK (0.43.0 or later, no beta header). The block's `type` is `document`, the nested `source` has the `type` `file`, and `fileID` holds the ID:

```php
['type' => 'document', 'source' => ['type' => 'file', 'fileID' => $file->id]]
```

Here `$file` is the object returned by `$client->files->upload()`. The block belongs in the `content` array of a message passed to `$client->messages->create()`, and the message fails if the file has expired.